A researcher might want IC50 results from their two most recent Benchling experiments set against recent PubMed articles about AAV stability. Another might want the main findings of Benchling experiments summarized and checked for alignment with trends in external literature. The first request is cross-source comparison and the second is insight summarization, two example uses of the Benchling integration in Claude.